# A Conversation About a Bedrock Service Moving to `anthropic` Python SDK 1.x

Two engineers are upgrading a service that calls Claude on Bedrock from the 0.x line of the `anthropic` Python SDK to 1.x.

**Priya:** The process dies at startup with `ValueError`, on the line `AnthropicBedrock()`.

**Tomas:** The client found no region. On 0.x it warned and fell back to `us-east-1`; on 1.x both `AnthropicBedrock()` and `AsyncAnthropicBedrock()` raise at construction. The SDK tries `aws_region=` first, then `AWS_REGION` or `AWS_DEFAULT_REGION`, then the region configured for the boto3 session or `aws_profile`.

**Priya:** So I hardcode `"us-east-1"`?

**Tomas:** Only after someone confirms that the old implicit default is the region we were really using. Otherwise find out which one we want and pass it on purpose.

**Priya:** Next, our stream loop records whatever arrives in the `amazon-bedrock-invocationMetrics` frame.

**Tomas:** That frame never reaches the loop now. When streaming from Bedrock, 1.x skips event types the SDK does not know, and this frame is the only known case. Code that filtered it out can be deleted, but ours consumed it, so the service owner has to hear that those metrics are gone.

**Priya:** Then there are these headers:

```python
default_headers = {"X-Team": "search", "x-team": "ranking", "X-Build": b"42"}
```

**Tomas:** That line has two problems. Header names are matched without regard to case on 1.x, so the later `x-team` replaces `X-Team`. If the receiver needs both values, put them in one entry with a comma between them. And a `bytes` value raises an error, so it has to be decoded to a string:

```python
default_headers = {"X-Team": "search,ranking", "X-Build": b"42".decode()}
```